**Q: My MCP servers are already set up in `.vscode/mcp.json`, so Claude Code should pick them up automatically in VS Code, right?**

No. To use Model Context Protocol (MCP) servers from `.vscode/mcp.json` with Claude, you also need to add them in the `/mcp` dialog of the Claude Code VS Code extension. The same applies to servers in your VS Code profile's `mcp.json` file.

Type `/mcp` in the prompt box, click **Add server**, and enter a name. Pick the stdio transport for a local command or the HTTP transport for a URL, select a scope, and click **Add server**. Then start a new conversation and type `/mcp` to check that the server shows **Connected**.